Per-turn content is input that changes with every exchange in a Claude API conversation. For prompt caching it belongs at the end of the prompt, after the last `cache_control` breakpoint. A breakpoint's cache key covers only the bytes up to that marker, so material placed beyond the final one can change each turn without invalidating the cached prefix in front of it.